The spend limit heads-up in Claude Tag is a Slack message with three parts. It begins with `:warning: Heads up`. It names the share of the limit that has been used. It also says that an Owner of the Claude organization can raise the limit. Claude posts it when usage passes 75% of the monthly limit and again at 90%.